**Decision Guide: Matching a Question to an Ubersuggest Plugin Feature**

The Ubersuggest plugin in the Claude marketplace groups its SEO (search engine optimization) research into features. Four common questions map to four of them.

**"What should I write about, and how hard is the keyword?"** Keyword research fits this question. It reports search volume, CPC (cost per click) and two difficulty measures, SEO difficulty and paid difficulty. For finding topics, it supplies related keyword suggestions, Google autocomplete ideas, search intent and content ideas. Its tools include `keyword_overview`, `keyword_metrics`, `keyword_suggestions`, `google_suggestions` and `content_ideas`.

**"Who links to a site, and where could I gain links?"** The backlink features apply here. Backlinks are links from other sites, and the plugin provides data on them and on referring domains, plus anchor texts (the clickable words of links), overview metrics and opportunities taken from competitors. The matching tool names are `backlinks`, `backlinks_overview`, `linking_domains`, `anchor_texts` and `backlink_opportunity`.

**"Does my site have technical problems?"** A site audit addresses this. The user runs a crawl of the site, tracks it as it proceeds and gets the technical issues and affected URLs as a list. For questions about performance, the plugin has PageSpeed performance audits.

**"Does my brand show up when people ask AI assistants?"** AI Search Visibility is the feature for this case. It shows how a brand appears in AI assistant answers and includes visibility reports per prompt. The plugin's tool list contains `brand_visibility_overview`, `brand_prompts` and `brand_config`.